**Benchmarking Claude Fable 5.1 against Claude Opus 5.6 and Claude Haiku 5.5 with identical requests and no tuning. Fair fight?**

The requests match, but the effort levels don't. `effort` is the parameter that steers how much a model with adaptive thinking thinks, and its Claude API default varies:

- `high`: Claude Fable 5.1 and Claude Fable 5.2
- `medium`: Claude Opus 5.6, Claude Sonnet 5.6 and Claude Haiku 5.5

With `effort` unset, your test runs Claude Fable 5.1 at `high` and the other two at `medium`. Set the value explicitly on each model, or record in your results that each one ran at its own default. If you add more models, check their specifications first: a Claude model with no listed default effort value doesn't support the parameter.